**Q: I was browsing Anthropic's knowledge-work-plugins repo on GitHub and saw a folder called probe-sdk in the Zoom plugin. What is it for?**

It holds a background reference skill for the Zoom Probe SDK. The skill file is at `partner-built/zoom-plugin/skills/probe-sdk/SKILL.md`, inside the partner-built Zoom plugin, a Claude plugin for planning, building and debugging Zoom integrations. Its subject is preflight diagnostics, meaning checks run on a user's device and network before a meeting or session workflow begins. The skill gives Claude routing rules, a common lifecycle pattern, typical scenarios and links to further reference files for that diagnostic work.